Server tool errors on the Claude API are delivered by the API itself, inside the result block of the tool that failed. A network issue during web search is one example. Your code sends no `is_error` result for them, which is the difference from client tools, where you report failures in a `tool_result` block. In most cases Claude carries on afterward, either trying another approach or giving the user an explanation.